A freelance developer, Hana, has taken over a client's booking system halfway through. Before letting an AI agent write code, she wants it to know the goals and limits of each piece of work, which tasks hold up the others, and what the client's wider strategy is.

According to its listing in the Claude marketplace, the Pathmode MCP Server gives AI agents three kinds of material from a product team's Intent Layer. The first is structured specifications, made of objectives, outcomes, constraints and edge cases. The second is dependency graph analysis, which covers the critical path, bottlenecks and cycles. The third is workspace strategy context. Hana's question about goals and limits maps to the specifications, her question about blocking tasks maps to the graph analysis, and the client's direction maps to the strategy context.